An associate who inherited forty households from a departing colleague opens a prep doc and finds no risk profile for one family, even though their holdings are listed. The doc came from the `/pre-meeting` skill in Anthropic's Claude for Financial Advisors plugin, and the gap is deliberate. Its Client Snapshot covers household, AUM (assets under management), tenure and risk profile. When no connected system returned a value for tenure, last review date or risk profile, the row reads "— pending [connector]", naming the connector to the system involved. The skill forbids a figure or profile inferred from the holdings.

For the personal side of the family, the associate turns to Relationship Signals. That part lists client concerns and sentiment, life events, upcoming personal dates such as birthdays and anniversaries, and proactive talking points, and each signal is cited to where it came from.